A product manager at a fashion retailer is under pressure to shave a little time off each assistant reply, even if answers get worse. Ali Shazal and Matthew Koen, authors of Anthropic's "A guide to the anatomy of effective commerce agents" (September 2, 2026), agree that latency matters and that consumer surfaces are the least forgiving. They reported, however, that on agentic surfaces outcome quality consistently moved metrics like retention, engagement and cart size. Whether the answer was relevant and the task actually completed counted for more than marginal latency gains.

Their advice is to attack latency on two fronts without spending intelligence. The first is minimizing end-to-end latency through good engineering. The second is reducing perceived latency, the time felt until the screen does something, since time spent watching an agent work reads as progress.